Validate Plugin Marketplace Repository, the Plugins API endpoint that checks whether a marketplace in a public GitHub repository would synchronize into claude.ai, accepts an Admin API key that has the `read:plugins` scope or the `write:plugins` scope. Either one is enough. The `read:org_audit` and `read:compliance_org_data` scopes do not grant access to it. Only Claude Enterprise organizations without HIPAA readiness enabled have the Plugins API.